The word "approved" appears on screen, and the developer of a flooring wholesaler's staff pricing assistant tells everyone that setup starts tomorrow. Then she looks for terms to accept and finds none.

Approval of an Enterprise Frontier Safeguards (EFS, in beta) application comes in three forms, shown on the application's page in Anthropic's Verification Portal:

- **Approved**, with **Finish setup**: continue to setup.
- **You're approved**, with **Set up organizations**: the EFS terms aren't open to the company. For EFS, click **Contact support**.
- **Setup isn't open for this organization yet**: approved, but this organization can't accept the terms. Click **Contact support**.

Her page shows the second. Where Legacy zero data retention (Legacy ZDR) applies, she can still get the data retention exemption in Finish setup, which allows supported Covered Models (models that require data retention) under Legacy ZDR.